Whenever a tenant reports a fault through a property-maintenance app, its Claude API agent first requests the unit's details and then the open work orders. The app already knows the unit number from the login, so both requests are predictable.

Predictable opening calls can be prefetched. The application runs those two lookups itself, before the first model call, and places the results in the first user turn alongside the tenant's message. Claude starts with the data in hand, and the calls that existed only to ask for it are gone. This matters because each call in an agent loop pays its own time to first token.

The tradeoff is more to read. The prefetched results add input tokens to the calls that remain, so the developer should time the new version, covering both the typical wait and the slow tail.